A plain `http://` address does not meet the rules for a Model Context Protocol server in a Messages API request, since the server's `url` must begin with `https://`. Each server also needs a unique identifier, `name`, which one and only one MCP toolset in the `tools` array points to, and a `type`, for which `url` is currently the sole supported value. These three strings are mandatory in every `mcp_servers` entry of the beta MCP connector.